**Q: We've used the Zoom Video SDK for Web for a while, but I haven't touched screen sharing much. Which events tell me that the sharing privilege changed, or that the audio going along with a share was switched on or off?**

Two separate events cover those cases. `share-privilege-change` fires when the share privilege changes and passes a `privilege` field of type `SharePrivilege`. `share-audio-change` fires when the share audio state changes, and its `state` field is either `'on'` or `'off'`.

```typescript
client.on('share-privilege-change', (payload: {
  privilege: SharePrivilege;
}) => {});

client.on('share-audio-change', (payload: {
  state: 'on' | 'off';
}) => {});
```

Both appear among the screen share events in the events reference of the Zoom plugin, a partner-built Claude plugin in anthropics/knowledge-work-plugins. The share audio values are lowercase strings.